In the `ant` CLI, `beta:files list` with the `--scope-id` option performs a session-scoped file listing for Claude Managed Agents, which is in beta. The command has to be run with `--beta managed-agents-2026-04-01` added:

```bash
ant beta:files list --scope-id <session-id> --beta managed-agents-2026-04-01
```

Here `<session-id>` is a placeholder for the session's ID. The flag is needed because filtering files by scope requires the Managed Agents beta header, even though the Files API is otherwise out of beta.